Up to 25 domains fit into one Prospector lookup when Claude qualifies a seller's list with the Common Room plugin. The domains go in together as an `or` group made of `eq` clauses, so a list with 60 new domains would need at least three queries. Each returned company is then tied to its original row through the `primaryWebsite` field. This batching rule applies to `ProspectorCompany` queries in List Mode of the plugin's prospect skill.